**`forceRemoteSettingsRefresh` on a remote machine**

`forceRemoteSettingsRefresh`, set to `true` in a remote machine's managed settings, refuses a Claude Desktop SSH session when Claude Code can't fetch your organization's server-managed settings.

```json
{
  "forceRemoteSettingsRefresh": true
}
```

If the machine needs a proxy, set the proxy up for Claude Code before adding the key, or no session can start there. The key covers Claude Code run in a terminal on that machine as well, and sessions using credentials that don't fetch your settings can still start.